A data analyst is building a report on past sales calls made through Zoom. His request for the overall record is written, and to fetch one entry he simply appended an ID to the same URL. A reviewer flags the path as wrong.

The Zoom Auto Dialer API, as listed in the Zoom plugin for Claude (anthropics/knowledge-work-plugins), has two Call History & Reporting endpoints whose paths are spelled differently:

```
GET /dialer/call-history
GET /dialer/call-histories/{callHistoryId}
```

The first is Get Call History, operation ID `GetCallHistory`, and uses the singular `call-history`. The second is Get Call History by ID and uses the plural `call-histories`. Its operation ID is `GetCallDetailsbyCallID`, which does not match the wording of its summary. The analyst changes his by-ID request to the plural path, under the base URL `https://api.zoom.us/v2`.